Deleting and re-registering every alert receiver was the approach a solar-installer quoting tool had sketched for bringing them under the encryption key it recently attached to its default workspace. Two requests per receiver do the job in place.

An organization webhook endpoint (beta, Claude API Admin API) created before a customer-managed encryption key took effect keeps each value under Anthropic's key until a request encrypts that value. To move them, send both of these with the `anthropic-beta: webhooks-2026-10-07` header:

```
POST /v1/organizations/webhooks/{webhook_endpoint_id}
POST /v1/organizations/webhooks/{webhook_endpoint_id}/regenerate_signing_secret
```

The first, any update, encrypts `name` and `description` with your key. The second encrypts the signing secret. Doing only one leaves the rest under Anthropic's key. The old secret stops working at once when replaced, and even retries of earlier events carry the new signature, so the receiving service needs the new secret right away.